**The scope field is locked when I make a federation rule from the create-tunnel window in the Claude Console. Did I miss a setting?**

No. The Console's create-tunnel modal locks the scope to `workspace:manage_tunnels` when you create a rule from it. In Workload Identity Federation, a rule's `oauth_scope` determines which endpoints the minted token can call, and this scope grants access to the MCP tunnels API. A token that carries it can:

- create, list, get, and archive tunnels
- register and archive CA certificates
- reveal and rotate the tunnel token

Requests to endpoints outside the token's scope return HTTP 403, so don't expect this token to serve other Claude API calls.